Seeing the actual prompts and responses of messages flagged by automated safety monitoring takes one specific IAM action on Claude Platform on AWS. Of the four Safety Cases API actions, only `RevealAccountComplianceReviewItem` authorizes it, so a reviewer who holds just `RevealAccountComplianceReviewCases` and `RevealAccountComplianceReviewNotices` lacks permission for that content. Submitting a response to a Safety Case is a separate permission that ends with the case closed, and its action is `RespondToAccountComplianceReviewCase`.